**Q: Minimum input for the `anthropic_beta_bedrock_memory_store` data source? Guessing I look the store up by name.**

The lookup is by ID, not by name. In the Anthropic Terraform provider (public beta), this data source retrieves a memory store, a named container for agent memories on Amazon Bedrock. Its one required argument is `memory_store_id`, a String holding the ID of the store to retrieve. Those IDs have the form `memstore_...`.

```hcl
data "anthropic_beta_bedrock_memory_store" "example" {
  memory_store_id = "memstore_..."
}
```

The read-only `id` attribute is that same memory store ID. The store's `name` is read-only too, so it is something you get back and not something you supply.